**If I leave `speed: "fast"` on an Opus 4.7 or Opus 4.8 agent in Claude Managed Agents, won't it just quietly run at normal speed?**

It won't fall back. Fast mode has been removed from Opus 4.7 and Opus 4.8, and `speed: "fast"` on either model returns an error.

You can stay on the model and remove the `speed: "fast"` setting, or move to a model that has fast mode in Managed Agents (beta). Those are Claude Opus 5.5, on the Claude API and Claude Models on Google Cloud (Anthropic managed), and Claude Opus 5, on the Claude API only. For Opus 5.5 the `model` config object is:

```
{id: "claude-opus-5-5", speed: "fast"}
```